The teacher plan, the document with `id: teacher_plan` in the math reference of the `k12-lesson-differentiation` skill (anthropics/k12-teacher-skills), has a maximum length of 3 pages, which in practice means about 1,200 words rendered. When trimming, Claude is told to tighten the tier sections and the overview before touching the closers: Flexible Grouping, Why this works and Next Steps. "Why this works (1)" and "Why this works (2)" are required and cannot be dropped to meet the budget.